While reviewing a research agent he inherited, Daniel wants to know where the links it opens may come from: text that users type, output of the team's own tools, or earlier web results. The saved definition shows a null, and he suspects fetching is switched off.

The field is `url_sources`, on the `web_fetch` tool config inside the `agent_toolset_20260401` toolset of a Managed Agents agent. The Claude API returns it from `POST /v1/agents`, a beta endpoint that needs `anthropic-beta: managed-agents-2026-04-01`. `url_sources` states which sources contribute URLs that the tool may fetch. Null means it was not set, and that allows every source, the opposite of Daniel's guess. Whether the tool is on is shown by the separate boolean `enabled`.

When `url_sources` has a value, responses always give it in object form, with the members `client_tool_results`, `server_tool_results` and `user_input`.